When one agent session does research that a later session will continue, the prompt can state two things: where the notes go and who will read them. The Claude Cookbook's context engineering notebook uses this pattern with the Claude API memory tool (`memory_20250818`), which lets Claude write files to storage that the application manages. Its Session 1 prompt, the Python variable `S1_TASK`, ends by telling the agent to "save your comparative findings to /memories so a follow-up session can build on them". The path gives the location, and the final clause gives the purpose.